**How would I confirm that `--workspace-id` changed the request?**

*My Claude API key is scoped to the organization, so I pass `--workspace-id` to `ant`. I'd rather verify than assume.*

Add `--debug`, which is how you check the headers an `ant` command really sends. The global `--workspace-id` flag is sent as the `anthropic-workspace-id` header, so look for that name in the request printed to stderr.

```bash
ant --debug --workspace-id wrkspc_... beta:agents list
```

For an agent listing, the trace also shows headers such as `Anthropic-Beta`, `Anthropic-Version` and `Authorization`. The API key in `Authorization` is redacted, so you see the header without the secret. Admin API commands are an exception for this flag: their own `--workspace-id` names the workspace they manage.